`user_agent` and `client_platform` are two columns in Claude Enterprise audit logs that describe the client behind an event. `user_agent` holds the User Agent header, which contains information detailing the program used to execute the event. `client_platform` corresponds to mobile platforms and indicates either iOS or Android. Both have the type `str | None` and carry a value only if one is available for that event.